A legal operations lead at a publishing house is midway through reviewing a supplier's AI contract when it becomes clear that her team never wrote down a stance on where data may be processed. The vendor-ai-review skill in Anthropic's claude-for-legal repository (ai-governance-legal plugin) covers this case. When the team's playbook, its recorded vendor positions, defines nothing for a term on the skill's list, Claude is told to ask: "Your playbook doesn't cover [term]. What's your default position, your acceptable fallback, and your automatic no? I'll add it to `~/.claude/plugins/config/claude-for-legal/ai-governance-legal/CLAUDE.md` so the next review is consistent." Here the term would be data residency. She supplies the three answers, and they go into that file, so later reviews compare vendors against the same position.